A QA engineer, Lindiwe, is writing tests for code that looks up a person's Workspace membership. She wants a fake reply for her test suite and had been guessing at field names such as `role` and `id`.

She can copy the real shape from the Claude API's Get Workspace Member endpoint, which sits in the beta organization section of the reference. Its example 200 response is a JSON object with four fields:

```json
{
  "type": "workspace_member",
  "user_id": "user_01WxYzAbCdEfGhJkMnPqRsTu",
  "workspace_id": "wrkspc_01AbCdEfGhJkLmNpQrStUvWx",
  "workspace_role": "workspace_admin"
}
```

The `type` field is shown as `"workspace_member"`. Next to it are `user_id`, `workspace_id` and `workspace_role`. Lindiwe replaces her guessed names with these, so `role` becomes `workspace_role`, and her single `id` splits into one field for the User and one for the Workspace.